**Q: Most scvi-tools 1.x models seem to follow the pattern `scvi.model.<NAME>.setup_anndata`. Do MultiVI and veloVI follow it too?**

Each departs from it in one way, according to the scvi-tools environment reference in Anthropic's Bio-Research plugin. MultiVI uses MuData, so its method is `setup_mudata`, called on a MuData object (`mdata`) with `rna_layer` and `atac_layer` arguments. veloVI keeps `setup_anndata` but lives in `scvi.external` rather than `scvi.model`, and it takes `spliced_layer` and `unspliced_layer`. The reference also lists mudata 0.2.0 as the minimum for MultiVI and scvelo 0.2.5 as the minimum for veloVI.

```python
# MultiVI (uses MuData)
scvi.model.MULTIVI.setup_mudata(mdata, rna_layer="counts", atac_layer="counts")

# veloVI
scvi.external.VELOVI.setup_anndata(adata, spliced_layer="spliced", unspliced_layer="unspliced")
```